A sales rep named Dario has just generated his team's voice rules from a batch of call transcripts, and he has a cold outreach email to send within the hour. He asks whether he must start a new session or load a file first.

Neither is needed. In Tribe AI's Brand Voice plugin, the guideline-generation skill produces the brand voice guidelines inside the conversation, so they are already present there. The plugin's command for creating content with them can use them immediately, without loading them from the file:

```
/brand-voice:enforce-voice
```

The saved copy at `.claude/brand-voice-guidelines.md` in the working folder serves future sessions, where the command finds it automatically. For the email at hand, Dario stays in the same conversation, runs the command, and works from the guidelines he just generated.